The Railway connector places two limits on what Claude does in a user's Railway workspaces, as stated in its Claude marketplace listing. The first concerns destructive actions, which are gated behind explicit confirmation. The second concerns reach: everything is scoped to the projects and workspaces that the user's Railway account can access, so the account's own access sets the boundary for the connector.